**Not every failure deserves a resend**

Sending the identical token again is the right response to a 429 error, a 5xx error, an `error` event in the stream, or a response that never arrives. A 400 whose code begins with `resumption_` calls for the specific fix tied to that code, while a `thread_` code on a message thread leads to the thread error steps. Budget for resends, since each served retry is billed and may repeat server tool calls. These rules cover resuming requests, the token-carrying requests of Claude Platform's Resumable Messages beta.